`science_metrics` and `design_metrics` are two product objects in a row from List User Activity, the Claude API endpoint `GET /v1/organizations/analytics/users` for Claude Enterprise organizations holding a key with the `read:analytics` scope. The first has five fields and the second has four, as the example response shows:

```json
"science_metrics": {
  "delegation_count": 0,
  "distinct_session_count": 0,
  "message_count": 0,
  "remote_compute_job_count": 0,
  "skills_used_count": 0
},
"design_metrics": {
  "distinct_projects_created_count": 0,
  "distinct_projects_used_count": 0,
  "distinct_session_count": 0,
  "message_count": 0
}
```